**Checklist for mounting GitHub repositories in a Claude Managed Agents session with PHP**

Repositories enter a session of Claude Managed Agents (beta) as session resources, meaning entries of the `resources` array given at session creation. Work through these steps with the Anthropic PHP SDK.

1. **Have the prerequisites ready.** A session needs an agent that already exists, plus an environment. The vault used below holds the GitHub MCP credential.
2. **Describe each repository with four keys:** `type` set to `github_repository`, the `url`, the `mount_path` and an `authorization_token` (a GitHub token such as `ghp_...`).
3. **Add one entry per repository.** A session accepts several, and every entry states its own URL, path and token.

```php
$resources = [
    [
        'type' => 'github_repository',
        'url' => 'https://github.com/org/frontend',
        'mount_path' => '/workspace/frontend',
        'authorization_token' => 'ghp_your_github_token',
    ],
    [
        'type' => 'github_repository',
        'url' => 'https://github.com/org/backend',
        'mount_path' => '/workspace/backend',
        'authorization_token' => 'ghp_your_github_token',
    ],
];
```

4. **Create the session** with the agent, environment, vault and resources together.

```php
$session = $client->beta->sessions->create(
    agent: $agent->id,
    environmentID: $environment->id,
    asyncTools: ['type' => 'enabled'],
    vaultIDs: [$vault->id],
    resources: $resources,
);
```

5. **Swap a token later on the existing session.** List the resources to obtain the ID, then update that resource. The snippet takes the first listed entry, so with two mounts confirm that it is the one you intend.

```php
$listed = $client->beta->sessions->resources->list($session->id);
$repoResourceId = $listed->data[0]->id;

$client->beta->sessions->resources->update(
    $repoResourceId,
    sessionID: $session->id,
    authorizationToken: 'ghp_your_new_github_token',
);
```

Step 5 spells the token `authorizationToken` because it is a camelCase named argument; the arrays in step 3 spell it `authorization_token`.